**Q: Doc, slides, or dashboard for our close numbers in Claude? And do I need to rewrite my whole prompt to switch?**

Choose by how the output will be used. Ask Claude for a doc when a reviewer, such as your controller, will read the explanation closely and edit it. Ask for slides when you will present the numbers, and for a dashboard when the team checks them throughout the close. No full rewrite is needed: change the sentence that requests a doc so it requests slides or a dashboard. A dashboard needs one more edit, which is naming your ledger as the source in place of the export.